**Q: I'm supervising a law school clinic in Illinois this semester. Does Anthropic's clinic plugin come ready to sanity-check Illinois deadlines?**

Not yet. In Anthropic's claude-for-legal GitHub repository, the Claude for Law School Clinics plugin keeps its Illinois deadline ranges in `legal-clinic/references/plausibility-bands/IL.md`, and that file is a placeholder structure. Plausibility bands are the typical ranges, one per deadline type, that the `/legal-clinic:deadlines` skill uses for its plausibility checks. The file opens by calling itself "a starting structure" and tells the supervisor to fill in the typical ranges and citations before relying on those checks for Illinois matters. As the supervisor, that step falls to you.